**Everyone says to add the new range before deleting the old one, but our Claude IP allowlist already has 1,000 entries. Now what?**

Make room first. The list holds at most 1,000 ranges, so a full one can't carry old and replacement ranges together, and the Admin API's IP allowlist endpoint (beta) answers a write that would grow it further with 400 `ip_allowlist_too_many_ranges`.

You have two ways to free slots: remove ranges that nothing uses, or combine several ranges into one broader range. A combined range can be no broader than `/8` for IPv4 or `/32` for IPv6. With space available, go back to the usual order and add new ranges before removing the ones they replace.